**Why the async client has `close()` and not `aclose()`**

Sync and async are separate classes of the same shape in Anthropic's Python SDK, and their methods carry matching names. A contributor adding a method to an `Async*` class reuses the sync method's name instead of putting an `a` in front of it, so the async client's method is `AsyncAnthropic.close()`. The exception covers names dictated from outside the SDK: `aclose` appears only when an external protocol, for example `httpx2.AsyncByteStream`, calls for that name. Contributors find this rule in CLAUDE.md, the guide in the `anthropics/anthropic-sdk-python` repository.